Omar maintains Group Policy for an agency's Windows desktops and has been asked to point Claude Desktop at Claude for Government on all of them. He needs the registry location and the value type.

Claude Desktop on Windows reads string (`REG_SZ`) values by name under `HKLM\SOFTWARE\Policies\Claude`. He can deliver them with Group Policy, Intune, or any tool that writes machine policy. As a `.reg` file, the settings look like this:

```text
Windows Registry Editor Version 5.00

[HKEY_LOCAL_MACHINE\SOFTWARE\Policies\Claude]
; substitute the Claude for Government host
"bootstrapUrl"="https://<claude-for-government-host>/gateway-api/user/bootstrap"
"disableDeploymentModeChooser"="true"
"deploymentMode"="3p"
```

Each value is a string, including `true`. The first points the app at Claude for Government, the second hides the claude.ai sign-in option, and the third, required on Claude Desktop 4.16336.0 or later, keeps the app on Claude for Government.